`inferenceBedrockAwsCliPath` is a string key in the Claude Desktop on 3P (third-party) managed configuration, available since version 1.13576.0 and shown in the app as "AWS CLI path". It takes the absolute path to the `aws` executable. Left unset, the executable is found on PATH. The key is consent-required, so by default a value from a bootstrap server applies only once the user approves it, unless machine-scoped device management set that server's address.